**API-added text in running and late results**

With async tools, the Claude API adds short text of its own to two kinds of tool result. A running result is a `tool_result` block with `status: "running"`, and a late result is another `tool_result` block sent afterward for the same call. The application doesn't write the added text and doesn't parse it. It does count toward input tokens, though. For a late result, the API adds one or two tokens for each line of the tool's output, so an output with many lines picks up more tokens.